**Migration checklist: moving an Anthropic SDK service from API keys to federation**

A service that calls the Claude API with a static API key can switch to Workload Identity Federation (WIF), in which the Anthropic SDK trades a JWT from your identity provider for a short-lived Anthropic token. Work through these items in order.

1. **Set the variables that switch federation on.** The SDK performs the exchange with no constructor arguments once `ANTHROPIC_FEDERATION_RULE_ID` (`fdrl_...`), `ANTHROPIC_ORGANIZATION_ID` (the UUID on the Claude Console's Organization page) and one identity token variable are all present. The SDK reads `ANTHROPIC_WORKSPACE_ID` too, but activation does not depend on it.
2. **Supply the JWT.** Point `ANTHROPIC_IDENTITY_TOKEN_FILE` at a path such as `/var/run/secrets/anthropic.com/token`. Each exchange rereads that file, so a projected token that rotates on disk stays current. If your platform injects the JWT as a variable, put the string in `ANTHROPIC_IDENTITY_TOKEN`.
3. **Remove the key from code.** A constructor argument (API key, access token or credentials) overrides everything else.
4. **Remove the key from the environment.** `ANTHROPIC_API_KEY` and `ANTHROPIC_AUTH_TOKEN` override federation entirely. Unset them. Setting one to an empty string is not enough, because a blank variable can still hold its place in the precedence chain.

```bash
unset ANTHROPIC_API_KEY ANTHROPIC_AUTH_TOKEN
```

5. **Confirm that nothing else ranks higher.** The SDK stops at the first source that yields a credential:

| Rank | Credential source |
| --- | --- |
| 1 | Constructor argument |
| 2 | `ANTHROPIC_API_KEY` or `ANTHROPIC_AUTH_TOKEN` |
| 3 | `ANTHROPIC_PROFILE` |
| 4 | Federation environment variables |
| 5 | Active profile from `<config_dir>/active_config`, falling back to a profile named `default` |

A leftover `ANTHROPIC_PROFILE`, which names a configuration profile, therefore also wins over the variables from steps 1 and 2.